**Finding out what a server offered during a request**

To learn which tool names, descriptions and input schemas a remote Model Context Protocol server handed to the Messages API, look at the start of the response. If the request used the beta MCP connector with `mcp-client-2026-11-21` or `mcp-client-2026-09-15`, every server that was asked for its tools contributes one opening block of type `mcp_tool_listing`. A listing for `example-mcp` might show a tool `echo` described as "Returns the text it receives." In the Python SDK, given the API's reply in `response`:

```python
for block in response.content:
    if block.type == "mcp_tool_listing":
        print([tool.name for tool in block.tools])
```